Skipping the separate events call is possible when the target result and its rubric are known at the moment a session is created. The outcome definition, a single `user.define_outcome` event, rides along in the create request, so the session comes into being and the agent starts toward the outcome from that one call. Claude Managed Agents (beta) accepts the event in `initial_events`. Java and PHP developers will find the parameter as `initialEvents`, while C# and Go developers use `InitialEvents`.